**Q: I never wrote prompts for the worker agents in my Claude Managed Agents dynamic workflow. So who decided what "passed" means in the results?**

The workflow did. In Claude Managed Agents (beta), the agent writes a dynamic workflow, and that workflow writes the prompts for its agents. When you review it, read how those prompts define words like "passed" or "confirmed", because the results carry that definition rather than yours.

Without a paid turn, you can read the `system` on a thread's `agent` (for agents the workflow defined) and its first input, an `agent.thread_message_received` on that thread's own stream. The API doesn't return the workflow itself. Asking the agent to print it costs a paid turn and yields the agent's copy, not a record.